**Q: Someone on my team said Anthropic gave the Agent Skills standard to the Linux Foundation, the same place MCP lives. Is that accurate?**

Yes. Anthropic published Agent Skills as an open standard in December 2025. On October 22, 2026, it donated the standard to the Agentic AI Foundation under the Linux Foundation, where MCP, the standard for agent connectivity, also sits.

Anthropic's reasoning is about portability. It believes that skills, like MCP, should be portable across tools and platforms, and that the same skill should work whether a person is using Claude or other AI platforms.